A county records administrator is planning agents that will read through a huge store of documents. With that volume, she cares about how many tokens each run consumes and whether answers pad themselves out.

Box, in a testimonial on the Claude Platform page, described a similar concern: its customers use Box AI on enormous amounts of content, so speed and cost are a top priority. In Box's evaluations, Claude Opus 5.5 used a third of the tokens Opus 5 did, and its answers were 40% less verbose without losing accuracy. Box said it expects that to matter a lot for teams running agents across their content in areas like financial services and the public sector. The administrator's work falls in the second of those areas, though the figures describe Box's own evaluations.